`name` is a YAML frontmatter field in `SKILL.md`, the file at the top of a custom Agent Skill bundle for the Claude API. Its maximum length is 64 characters. Only lowercase letters, numbers and hyphens are allowed. XML tags are forbidden, and so are the two reserved words `anthropic` and `claude`.